Ravi maintains a COBOL billing system at an insurer, and the copy he was handed came from an old backup. He suspects pieces are missing and does not want a dependency diagram drawn over holes.

The modernize-preflight command of the code-modernization plugin for Claude Code covers this in Check 4, Source completeness. Its reasoning is that a dependency map is only as good as what is in the tree. Under `legacy/$system`, the folder holding the system's code, it looks for the stack's equivalents of four things:

- Includes that are referenced but missing, such as copybooks, headers and imports that resolve nowhere, counted, with the top names listed.
- Deployment and config descriptors.
- Data definitions: DDL, schemas, record layouts and ORM mappings.
- Binary-only artifacts, meaning load modules, jars and DLLs with no source code, which are flagged right away.

Ravi's missing copybooks would appear in the first list.